Having no workspace attached does not make every field of a Claude API external key config editable. The general rule locks `geo` and `provider_config` only after a workspace references the organization's CMEK config, but one provider has two values that are never changeable. For a Google Cloud key, the beta Update External Key endpoint cannot switch the provider to another one and cannot alter `key_name`, whether or not the config is in use.